A language-tutoring app may want Claude to recall, at the start of each new session, which lessons a learner finished earlier. On the Claude API, carrying context across sessions is the job of the memory tool, where Claude reads from and writes to files in `/memories`. Plan for building the persistence layer yourself. Because memory runs client-side, Anthropic does not host the data, and the storage backend behind that directory is the developer's to implement.